Renaming a Claude Managed Agents agent requires a non-empty string whose length is 256 at most, for example:

```json
{"name": "My First Agent"}
```

An update can replace this human-readable label or leave it alone by not sending it, but removing it is not possible, and an empty string is not a valid value. The label is set through the `name` field of the beta Update Agent request, `POST /v1/agents/{agent_id}`.